**Eval harness on Opus 4.5. Want A, B or C back, nothing else. Shell example?**

Combine a prefill (opening text in a final `assistant` message, which Claude continues) with a one-token limit:

```bash
ant messages create \
  --model claude-opus-4-5-20251101 \
  --max-tokens 1 \
  --message '{role: user, content: "What is Latin for ant? (A) Apoidea, (B) Rhopalocera, (C) Formicidae"}' \
  --message '{role: assistant, content: "The answer is ("}'
```

The prefill stops right before the letter, so Claude Opus 4.5 writes the letter first. The Messages API response has `text` `C`, `stop_reason` `max_tokens` and `output_tokens` of 1. Raise `max_tokens` when you want a longer answer. Claude Opus 4.5 is deprecated on Anthropic-operated platforms, and its recommended replacement doesn't accept a prefill.